For a tool in the local Microsoft 365 connector of Claude Desktop on 3P to work, the scope it needs has to be consented on the Entra app registration and must not be left out of an explicit `scope` list in the entry. The remedy for a gap is to put the scope in both locations and have admin consent granted. Until then, the connector, which calls Microsoft Graph directly from the device, returns a permission error or a Graph `403` for that tool.